**Q: I'm new to this and a bit nervous about burning through credits. If I ask Claude to enrich a list of contacts with FullEnrich, will the plugin stop and ask me before it spends anything?**

The tools themselves will not force that pause. FullEnrich's Claude marketplace listing states that its MCP (Model Context Protocol) tools "do not enforce a separate pre-spend confirmation gate."

FullEnrich therefore advises you to review the scope and the requested fields with your assistant before execution. For an enrichment job, that means going over which contacts are included and which details you are asking for. Enrichment, reverse email lookup and search exports consume credits, while search previews are free. The `get_credits` tool shows your balance beforehand, though it gives no cost estimate.